# Code review: refresh request for an MCP Events webhook

The change under review refreshes a webhook subscription under the MCP Events extension (SEP-3415, created 2026-10-05, status Final). It sends these `events/subscribe` params on every refresh, and they contain three errors:

```jsonc
// INCORRECT
{
  "id": "sub_a3f1c8e2b0d49f7e",
  "name": "incident.created",
  "arguments": { "severity": "P1" },
  "delivery": {
    "mode": "webhook",
    "url": "https://proxy.example.com/hooks/client123",
    "secret": "my-team-secret"
  },
  "cursor": null
}
```

**The secret is invalid.** The HMAC signing secret is a required, client-supplied value in Standard Webhooks symmetric form: the literal `whsec_` plus 24 to 64 random bytes in base64. A conforming server must answer `InvalidParams` here and will not generate a replacement. Client SDKs should produce the secret on the application's behalf and should not offer an interface that invites hand-picked strings.

**The subscription `id` does not belong in the request.** The server derives it deterministically from `(principal, delivery.url, name, arguments)`, and it survives refreshes and restarts. Clients neither create nor send it. Its use is routing: the receiver finds it in the `X-MCP-Subscription-Id` header of each POST.

**The cursor is discarded.** A `null` cursor means "start from now". Persist whichever cursor came last, from a delivery payload or a subscribe response, and always pass it. A live subscription treats it as a no-op; a lapsed one, or a restarted server, replays from it.

```json
{
  "jsonrpc": "2.0",
  "method": "events/subscribe",
  "id": 2,
  "params": {
    "name": "incident.created",
    "arguments": { "severity": "P1" },
    "delivery": {
      "mode": "webhook",
      "url": "https://proxy.example.com/hooks/client123",
      "secret": "whsec_<base64-of-24-to-64-random-bytes>"
    },
    "cursor": "cursor_start_001",
    "maxAgeMs": 300000,
    "ttlMs": 3600000
  }
}
```

The remaining top-level `id` is the JSON-RPC request ID. `ttlMs` suggests one hour; leaving it out takes the server default, and `null` requests no expiry.